**What is the Bio-Research plugin for Claude, and who is it meant for?**

The Bio-Research plugin is one of the plugins in Anthropic's GitHub repository anthropics/knowledge-work-plugins. It connects Claude to preclinical research tools and databases, covering tasks such as literature search, genomics analysis and target prioritization, with the aim of accelerating early-stage life sciences R&D. Its intended users are life science researchers. You can use it with Claude Cowork, or install it directly in Claude Code if that is where you work.